A new marketing coordinator at a nonprofit has been asked to write a one-page inventory of what the team's marketing add-on for Claude includes. She already has the query, discovery, Instagram and management tools written down and wants the rest, especially anything for getting help from the vendor.

Supermetrics Marketing Analytics, a plugin in the Claude marketplace, lists eleven further tools. Five are named for getting or reading information: `campaign_and_resource_get`, `get_dashboards`, `get_business_context`, `read_audits_and_monitors` and `get_user_and_team`. Three others are `get_today`, `creative_picker` and `marketing_utilities`. For the help portion of her inventory, the names to note are `supermetrics_guide`, `get_support_tickets` and `contact_supermetrics`, which refer to a guide, support tickets and contacting Supermetrics.